**Finding a full reference implementation of UI state in the email agent demo**

Developers who want to see state, rendering and actions wired together before building their own component can study one finished example in the email agent demo (anthropics/claude-agent-sdk-demos, TypeScript). Adding a task is handled by the action `create-task.ts`. Shifting a task from one column to another belongs to a second action, `update-task-status.ts`. The board is drawn by the React file `client/components/custom/TaskBoard.tsx`, while the shape of its data is defined in `agent/custom_scripts/ui-states/task-board.ts`. Together these four files form the Task Board that ships with the demo's UI State and Components System.